**Checking an environment's work queue in the Claude API beta**

To obtain statistics on the queue of work for one environment, a client of the Claude API beta makes a `GET` call to the `stats` path beneath that environment's `/work` segment. The environment is chosen by putting its ID in place of `{environment_id}`:

```
GET /v1/environments/{environment_id}/work/stats
```

Anthropic's beta reference on platform.claude.com calls this operation Get Queue Statistics.